A support-tools engineer finds that one-letter searches and pasted paragraphs both reach her directory lookup, and she would like each to be refused with a message that says why. The sample search tool in the Node/TypeScript guide of Anthropic's mcp-builder skill (anthropics/skills, written for v1 of the MCP TypeScript SDK) handles this in its Zod input schema. Zod validates input at runtime, and its `.min()` and `.max()` methods take a length and a custom error message:

```typescript
query: z.string()
  .min(2, "Query must be at least 2 characters")
  .max(200, "Query must not exceed 200 characters")
  .describe("Search string to match against names/emails"),
```

In this sample a query must have between 2 and 200 characters, and each limit has its own wording. Because the schema does the checking, the handler needs no length tests of its own.